Two engineers at a veterinary-clinic software company are drafting a plan to run their appointment-scheduling agent on their own servers. One of them proposes a single file that holds everything, from the listen address to the keys.

Self-hosted Claude Managed Agents splits those two kinds of values. The server reads its settings from one YAML file, and it reads its credentials from its environment. A credential never goes in the file. It reaches the server in one of two ways: through an environment variable, or through the identity that the cloud attaches to the host. The plan therefore needs one YAML file for settings and a separate route for each credential.

The team also needs access before it can deploy. Access to self-hosted Claude Managed Agents is requested by contacting the company's Anthropic account team.